**Picking a Workspace when one credential covers several**

When a Claude API credential is able to act on multiple Workspaces, a Messages API call has to indicate which Workspace it is for. A Workspace ID such as `wrkspc_011CZkZaBF1tNoB5wlCeusgy` does this, sent on `POST /v1/messages` in the `anthropic-workspace-id` header. Credentials tied to a single Workspace are free to omit it, with one condition: any value they include has to be their own Workspace's ID.